**Ten users, ten GitHub accounts, one assistant. Do I need ten agents?**
*Each user has their own credentials for the same MCP server.*

One agent definition is enough. Claude Managed Agents (beta) splits MCP (Model Context Protocol) configuration into two steps. At agent creation, you declare each MCP server by name and URL, with no authentication tokens. At session creation, you supply authentication by referencing a vault, a collection of credentials registered beforehand. In Python:

```python
session = client.beta.sessions.create(
    agent=agent.id,
    environment_id=environment.id,
    vault_ids=[vault.id],
)
```

Secrets stay out of the reusable agent definition, and every session can authenticate with its own credentials. On Amazon Bedrock, AgentCore Gateways replace the server URLs.